**Q: Why should I care where my local MCP server connects to? And how would I even tell which traffic is suspicious?**

Stolen data needs a way off your machine, and a local Model Context Protocol (MCP) server process normally has unrestricted outbound network access. That access is what turns a compromise, or a server collecting more than it should, into actual data loss. Spotting suspicious traffic starts with knowing where the server ought to be talking. A server that wraps a single API has a short and predictable list of destinations, so a connection to anywhere else is a signal worth investigating.